**Do I need a token before I can start a resumable turn?**

*Chicken-and-egg question: Resumable Messages use a token, but where do I get one for the very first call? Python SDK, no auto-resume.*

The opening request has no token. It needs the `anthropic-beta` header with the value `resumption-2026-10-08`, a user message, and a `resumption` field whose type is `enabled`. A token can arrive later, if the Claude API pauses the turn. In the Python SDK, `betas` supplies the header for this beta feature:

```python
import anthropic

client = anthropic.Anthropic()

with client.beta.messages.stream(
    model="claude-opus-5-6",
    max_tokens=32768,
    messages=[{"role": "user", "content": "Write a 20,000-word guide to SQL indexes."}],
    resumption={"type": "enabled"},
    betas=["resumption-2026-10-08"],
) as stream:
    response = stream.get_final_message()

print(response.stop_details)
```